**Recipe: from an uploaded rubric to a downloaded file (Python SDK)**

This recipe covers the two ends of a Claude Managed Agents outcome: the event that launches it and the calls that retrieve its product. An outcome is a described deliverable that the agent revises until a grader passes it against a rubric. Outcomes are in beta on the Claude API, Claude Platform on AWS and Claude Models on Google Cloud (Anthropic managed). You need a `client`, a `session` and a `rubric` already uploaded through the Files API.

**Launch.** A single `user.define_outcome` event starts the work.

```python
client.beta.sessions.events.send(
    session_id=session.id,
    events=[
        {
            "type": "user.define_outcome",
            "description": "Produce a CSV of supplier prices",
            "rubric": {"type": "file", "file_id": rubric.id},
            "max_iterations": 5,
        }
    ],
)
```

The event comes back as an echo that includes `outcome_id` and a `processed_at` timestamp. Other SDKs spell these `outcomeId` and `processedAt` (Java), `outcomeID` and `processedAt` (PHP), or `OutcomeID` and `ProcessedAt` (C# and Go).

**Retrieve.** Output files are written to `/mnt/session/outputs/` inside the sandbox. List them with the session ID as `scope_id` (Java `scopeId`, PHP `scopeID`, C# and Go `ScopeID`), and download by file ID.

```python
files = client.beta.files.list(scope_id=session.id, betas=["managed-agents-2026-04-01"])
for file in files:
    print(file.id, file.filename)

if files.data:
    content = client.files.download(files.data[0].id)
    content.write_to_file("/tmp/output.txt")
```

The list request must carry the `managed-agents-2026-04-01` header to filter by `scope_id`, which explains the `beta` namespace and the explicit `betas` argument. The download is made outside that namespace.

**If the CSV is absent.** The listing can lag the session's move to idle by a few seconds, so wait a moment and list once more. Appearing in the list means that the upload is complete.